**What an application listens for when an agent needs its tool**

Consider a support agent, built on Claude's Managed Agents, that needs order details from a `get_order_info` tool which the developer declared with `type` `"custom"`. The agent's request and the application's answer both travel as events. To notice the request, the application watches for `agent.custom_tool_use`. To hand back the order details for a call that is allowed, it sends the matching reply event, whose name is `user.custom_tool_result`.